Paying for an eval run just to discover that a configuration is too expensive is avoidable. A measured frontier-hard Claude migration did exactly that with its mid tier at high effort, which turned out to cost more than the configuration already passing. A cost projection can rule out such a candidate before any run, since something pricier than the current best cannot win on cost whatever it scores. The model × effort walk applies this as pruning by incumbent cost.